**I have a CSV on my laptop that my Claude Managed Agent needs to analyze. What's step one in TypeScript?**

Upload it first. In the TypeScript SDK (`@anthropic-ai/sdk`), the beta call `client.beta.files.upload` takes a read stream and returns a file object:

```typescript
import Anthropic from "@anthropic-ai/sdk";
import fs from "fs";

const client = new Anthropic();

const file = await client.beta.files.upload({
  file: fs.createReadStream("data.csv"),
});
```

Keep the returned `file.id`. That ID is what you hand over when you create the session with `client.beta.sessions.create`: it goes in the `file_id` field of a `resources` entry, such as `{ type: "file", file_id: file.id, mount_path: "/data.csv" }`. The order is therefore upload, then create the session that points to the upload.